**What should I grep for in an aging prompt?**

*Doing a manual pass before moving to a newer Claude model. Which phrases are red flags?*

Look for over-specific instructions that someone added to make up for an older model. Four are common:

- "verify twice"
- "be maximally thorough"
- a mandatory step-by-step procedure
- a hand-rolled reasoning scratchpad, meaning a space you told the model to think in before answering

A newer model follows instructions like these to the letter. The result is extra tool rounds and extra writing on your bill, with no gain in accuracy. On Claude Opus 5, for example, Anthropic's support-desk evaluation found that taking out "verify twice" lowered the cost per ticket.